**Finding the language that controls today**

After a contract has been amended, a lawyer may need to know which wording of a particular provision currently controls, or may want an overview of every change since the base agreement. Anthropic's claude-for-legal Commercial Counsel plugin covers both needs with one skill, amendment-history, which looks across the base agreement and all amendments. Its command takes one or more files:

```
/commercial-legal:amendment-history [file(s)]
```